"Work in a folder" is the option in the Claude Cowork chat bar that gives Cowork access to a user's existing research, company data or templates. To use it, the user downloads Claude Desktop, starts a Cowork session and selects the option. Individual files can also be added with the + button. The more context Claude receives, the more targeted its analysis becomes.